**Q: Claude Fable 5.2 costs way more than Claude Sonnet 5.6, so it must have a bigger context and fresher knowledge. Correct?**

Neither guess is right. Both models have a 1M-token context window and a 128K maximum output on the synchronous Messages API, and both run adaptive thinking (the model decides how much to think) that is always on.

On freshness, Claude Sonnet 5.6 is ahead, with a reliable knowledge cutoff of October 2026 against June 2026 for Claude Fable 5.2.

The price gap is fourfold: Fable 5.2 costs $8 input / $40 output per million tokens, and Sonnet 5.6 costs $2 / $10. Their effort defaults on the Claude API differ too. The effort parameter, which steers thinking, defaults to `high` on Fable 5.2 and `medium` on Sonnet 5.6.